A recruiter named Tobias hears that his company has turned on a way for Claude to get through login pages using the team's password manager. He wants to know where it shows up and what his laptop needs first.

The feature is 1Password for Claude, in which 1Password fills credentials on the page so that Claude never sees the password or one-time code. It is off by default for Team and Enterprise organizations. After it is enabled, eligible users see the integration in Claude Desktop.

Enabling it for the organization is only part of the setup. Tobias also needs four things installed on a Mac:

- the 1Password desktop app
- the 1Password browser extension
- Claude Desktop
- Claude in Chrome, the extension that lets Claude read, click, and navigate websites

Further requirements are listed in "Get started with 1Password for Claude" in the Help Center.